**What's the curl command to fetch a user profile from the Claude API?**

Call the Get User Profile endpoint at `api.anthropic.com`, with the profile ID at the end of the path:

```bash
curl https://api.anthropic.com/v1/user_profiles/$USER_PROFILE_ID \
    -H 'anthropic-version: 2026-10-21' \
    -H "Authorization: Bearer $ANTHROPIC_API_KEY"
```

Set `USER_PROFILE_ID` to the ID of the profile you want, which has the form `uprof_...`, and set `ANTHROPIC_API_KEY` to your API key, which travels as a bearer token in the `Authorization` header. A 200 response contains the `UserProfile` object, the record of an entity your platform serves through the API. Claude Platform on AWS and Google Cloud (Anthropic managed) use other hosts and other credentials for the same lookup.